A product designer named Ingrid is sketching an export flow for a recipe planner that runs inside Claude as an MCP App, an interactive UI served by an MCP server. She wants to know what people see between pressing her export control and getting their file, so that her help text matches.

When the app calls `app.downloadFile` (available in `@modelcontextprotocol/ext-apps` 1.1.2 or later), Claude asks the user to confirm before anything downloads. It shows a dialog titled **Download file**, or **Download files** when the request holds several files. The dialog lists the files in the request, and the user clicks **Download** to start the download. Ingrid can therefore write "Confirm in the Download file dialog" beside her button. The flow applies only where Claude offers downloads, which her developer checks by reading `app.getHostCapabilities()?.downloadFile` after `app.connect()` resolves.